**How to prepare an overnight earnings run with Claude Enterprise**

Anthropic's guide "The AI investment firm" names the overnight earnings run as an example of a longer task that Claude can carry out as an agent once someone gives it a goal. Several pieces described in the guide's Chapter 16 bear on such a run.

1. **Connect the data providers.** Anthropic's financial services plugins add finance skills along with connectors for providers such as FactSet, S&P Global, LSEG, Morningstar, PitchBook, and Moody's. Check the firm's subscriptions, since each provider may require its own.

2. **Connect internal data if the task draws on it.** Other connectors link Claude to Snowflake, Databricks, and the firm's own systems. They do so through the Model Context Protocol, abbreviated MCP.

3. **Have an owner enable cloud sessions.** On Enterprise plans, an owner turns on cloud sessions for the teams that need them. With cloud sessions on, scheduled tasks can run overnight with no one at a desk.

4. **Give Claude the goal and a schedule.** Claude takes on the longer task when it receives a goal, and it can run tasks on a schedule.

5. **Look at the steps.** As Claude works across files and the browser, it shows each step.

A due-diligence questionnaire is the guide's other example of a goal that Claude can take on as an agent.